**An easy copy-paste slip in the AKS Entra request**

Both the managed identity and the audience app registration have something called a client ID, so mixing them up is easy when wiring an AKS (Azure Kubernetes Service) pod to the Claude API. They are not interchangeable. The app registration's ID determines whom the Microsoft Entra token is addressed to, and it appears inside `api://<APP_ID>/.default`, sent as `scope`. The managed identity's ID tells Entra who is making the request; the webhook places it in the pod as `AZURE_CLIENT_ID`, and the request sends it as `client_id`.